**With no budget field, what makes Claude think more or less?**

*I'm on the Java SDK and just moved to adaptive thinking. I was about to write a helper that maps our old `budgetTokens` numbers onto levels. Good idea?*

Skip the helper: an old budget shouldn't be converted into a level. Under adaptive thinking, where Claude determines how much reasoning a request needs, the depth control is the effort setting. The Claude API calls it `output_config.effort`; it is `outputConfig.effort` in Java and PHP, and `OutputConfig.Effort` in C# and Go. Claude reasons more at higher effort levels.

Begin with the recommended effort levels, run your own evaluations at different levels, and compare the results. Effort guides depth without guaranteeing a token count, so use `max_tokens` (`maxTokens` in Java) when you need a hard cap on output.